`hook_execution_complete` is an OpenTelemetry event in Claude Code. Version 2.1.280 added two kinds of data to it: hook output sizes, and the number of oversized outputs saved to a file. The same release improved reporting on hook timeouts, so that the UserPromptSubmit hook timeout notice and the debug log each name which hook command timed out.